The morning after approving a batch of part number corrections, a production scheduler starts to worry that one of them was a mistake and that the original spellings are gone. The `data-consolidate` skill in Claude for Manufacturing, which joins a plant's exports and connector data into one dataset, plans for that moment.

Once approved fixes are applied, the skill has Claude list in its reply each mismatch class it applied, together with its count, so the scheduler has a record of what changed. The reply also notes that the verbatim values are kept in the `_verbatim` columns. The skill compares keys on their normalized form but stores the original exactly as the system recorded it, and that stored original is what allows any of the applied fixes to be undone.